Web search, as offered on Claude Platform, pairs two actions in one tool: it searches the web and it cites the results. It is a server tool, so the Claude API executes the search itself. This JSON tool object, placed in the `tools` list of a request, enables the basic version:

```json
{"type": "web_search_20250305", "name": "web_search", "max_uses": 10}
```

The response shows each call as a `server_tool_use` block, paired with a `web_search_tool_result` block through `tool_use_id`.